**Q: I've got monthly spend in a Claude sheet. How do I graph it and turn the overspent cells red?**

For the graph in Claude Sheets (beta), select the cells with numbers and choose "Insert chart" in the toolbar, or right-click and select "Make chart." Then pick a chart type. If you can edit the sheet and would rather use words, select your data, choose "Insert chart," describe the chart, and select "Make this chart."

Coloring cells by a rule is called conditional formatting. Select the cells, then "Conditional formatting" in the toolbar or the right-click menu. You can also type a rule like "red if over budget" and select "Write rules." Anything Claude does for you counts toward usage limits.